Non-interleaved thinking on the Claude API places reasoning at the start of a tool use cycle and not in the middle of it. Claude thinks before it requests a tool. Once the tool results come back, its reply consists of text alone. A new thinking block is generated when the next `user` turn outside the tool use cycle arrives. The exception is interleaved thinking, which lets Claude think between tool calls and after tool results; when it is enabled, the text-only rule does not apply.